A living suite is an eval that keeps being maintained after it is built. For an eval that compares models, prompts or configurations on the Claude Platform, this involves three habits. New failure modes seen in production become test cases. Saturated items, those that no longer separate the systems being compared, are hardened. The judge, which grades the outputs, is re-calibrated when it drifts. The practice is worth suggesting to an eval's owner regardless of what an audit of that eval finds.